**No `has_more` in session responses. When do I stop?**

My loop checks `has_more`, which works for Claude Compliance API groups and projects. Responses from the session endpoints don't include that field. Bug?

**Answer:** It's expected behavior. Among the Compliance API endpoints that paginate with an opaque `page` token, the stop signal differs. On the directory and project endpoints, finish when `has_more` is `false`. The session endpoints (local sessions, remote sessions and session messages) don't return `has_more`, so there you finish when `next_page` is `null`. Until then, send each `next_page` value unchanged as the next request's `page` parameter. A shared pagination helper needs both checks, and it shouldn't read an absent `has_more` on a session response as the end of the results.